A revoked badge, a deleted badge and a course that never had one all break the link between badges and finished courses on Claude Academy, Anthropic's site of courses on using Claude. A completion report built on the Admin API's enrollments endpoint (Claude Enterprise only, and not with HIPAA readiness enabled) therefore ignores the badge. Whether and when a member got a course's badge is recorded in `badge_issued_at`. Completion has its own test, which is that `status.type` is `completed`.